The `anthropic_beta_deployment` data source of the Anthropic Terraform provider (public beta) takes three arguments, all optional. `deployment_id` is a String holding the unique identifier of a Claude Managed Agents deployment. `find_one_by` is a nested set of filters. `betas` is a List of String with extra values for the `anthropic-beta` header. Every other top-level attribute in the schema is read-only.

```hcl
data "anthropic_beta_deployment" "by_id" {
  deployment_id = var.deployment_id
  betas         = var.extra_betas
}
```